Kofi upgraded to npm 12 last week. Today he updated his global Claude Code install, npm finished without stopping, and now `claude` prints `Error: claude native binary not installed.`

npm 12 and later skip install scripts by default. Claude Code's npm package depends on one of them: the postinstall step, which puts the native binary, the real executable, in place of a placeholder script. Installing or updating with npm 12 still completes, but without running that step.

For a global npm install, Kofi closes Claude Code and reinstalls the latest version with its script allowed:

```bash
npm i -g @anthropic-ai/claude-code --allow-scripts=@anthropic-ai/claude-code
```

If his organization restricts install scripts, he should ask before running the command. Switching to Claude Code's native installer and uninstalling the npm package also works, and updates then don't use npm, so the error doesn't come back.